For a weekly team meeting, every active deal gets the same five-part write-up. It opens with the status in one line, then covers the week's key developments, the milestones coming in the next 2 weeks, any blockers or risks, and the action items for the following week. Claude is given this format by the Weekly Deal Review step of deal-tracker, a skill in the investment-banking plugin of Anthropic's anthropics/financial-services repository.